`bash_20241022` is the earlier version of the Claude API bash tool, the client tool that lets Claude ask your application to run shell commands. Only one model works with it: the October 2024 Claude Sonnet 3.5, which is retired. A request that uses this version must carry the header `anthropic-beta: computer-use-2024-10-22`, and the SDK offers it solely through its beta namespace. New integrations should use `bash_20250124` in its place.